An analyst at a media company's European division wants a counterpart in the Asian division to review a forecast. Each division has its own Claude Enterprise organization, and the counterpart's name never appears as she types.

When a company's organizations share a parent organization, an Owner can turn on **Email invitations within your parent organization** (beta, Enterprise plans). Users can then invite colleagues in the other organizations to an artifact, even when **Email invitations outside your organization** is off.

She clicks "Share" and types the full work address, at a domain the company has verified, because such colleagues aren't suggested. When only this setting allows invitations, the Invite option reads "Within your parent organization." Any other address is refused: "Your organization only allows inviting people with an email address at your company. Check the address, or ask your admin."